After refactoring a billing module three times, Ahmed suspects that some of his comments still describe how the code used to work. Reading every comment against every function by hand would take the afternoon. In the PR Review Toolkit plugin from the Claude plugin marketplace, the agent for this is Comment Analyzer, which verifies that documentation is accurate by comparing it with the actual code. The toolkit's agents activate from what the user asks, so Ahmed starts the documentation review by typing a prompt like this:

```
Are my code comments accurate?
```

That request triggers the documentation review, and Comment Analyzer checks whether what his comments say matches what the code really does.